**Self-test: the Ruby client for Claude Managed Agents**

Answer each item before reading the key.

1. Name the three steps that take an empty Ruby project to a working client.
2. Under which namespace are agents, environments and sessions found?
3. `Anthropic::Client.new` is called with no arguments. Where can its credentials come from?
4. A developer signs in once with `ant auth login` and runs gem version 2.22.0. What will the client not do for them?
5. Which constructor form suits local development, and when is the other one justified?
6. Spot the error in this argument to `client.beta.agents.create`: `system: "You are a helpful coding assistant."`
7. Why does the SDK have a method written `send_(`?

**Key**

1. Run `gem install anthropic`, write `require "anthropic"`, and call `Anthropic::Client.new`.
2. Under `client.beta`, as `client.beta.agents`, `client.beta.environments` and `client.beta.sessions`.
3. From the `ANTHROPIC_API_KEY` variable, the `ANTHROPIC_AUTH_TOKEN` variable, or a profile left by `ant auth login`.
4. It will not renew that sign-in. Through at least gem 2.22.0, the client never does so.
5. The argument-free form is preferred, because it resolves credentials from the environment and keeps keys out of the code. The explicit form is reserved for when one specific key must be injected:

```ruby
client = Anthropic::Client.new                          # preferred locally
client = Anthropic::Client.new(api_key: "your-api-key") # only to inject a specific key
```

6. The keyword for the system prompt is `system_:`. The trailing underscore keeps the SDK from shadowing Ruby's `Kernel#system`.
7. Ruby already defines `Kernel#send`, so the SDK adds an underscore to avoid shadowing it. Managed Agents code in Ruby uses the underscored form throughout.